An agency maintains storefront helpers for three clients, one on Java, one on C# and one on PHP. All three agents should stop reading pages from URLs, and the agency wants the right construction in each language.

Claude Managed Agents controls this through the `web_fetch` entry in `configs`, the per-tool overrides of the prebuilt `agent_toolset_20260401`. These three SDKs build every entry from its per-tool type, here `BetaManagedAgentsWebFetchToolConfigParams`.

Java passes a built object to `.addConfig`, with the settings going where the dots are:

```java
.addConfig(BetaManagedAgentsWebFetchToolConfigParams.builder()...build())
```

C# uses an object initializer:

```csharp
new BetaManagedAgentsWebFetchToolConfigParams { Enabled = false }
```

PHP calls the static `with` method and a named argument:

```php
BetaManagedAgentsWebFetchToolConfigParams::with(enabled: false)
```

The C# and PHP lines both correspond to the JSON entry `{ "name": "web_fetch", "enabled": false }`.